**Q: I want to reword the notice people see at sign-in. Is that the Claude Desktop banner setting?**

They are two different things in Claude for Government. The system-use notification shown at sign-in is fixed text and cannot be edited. The **Claude Desktop banner**, found under Appearance on the **Config** page in the admin portal, is a persistent banner shown at the top of Claude Desktop. It is off by default and applies to Claude Desktop only. Turning that banner on or changing it leaves the sign-in notification as it is, since the two are separate.